Staff turnover at a property-management software firm leaves one administrator with a recurring checklist: invite the new hire to the company's Claude organization, remove whoever left, and review the keys in use. She tracks it all in a spreadsheet and sometimes falls behind.

That checklist maps onto the Claude Platform Admin API, which exists for organization management. It includes managing members, invites and keys, the three columns of her spreadsheet. She has a choice of tooling, since the Admin API can be used through the SDKs and through the CLI. A developer on her team could build the steps into the firm's onboarding program with an SDK, or she could run them as CLI commands.

Authentication comes first. The Admin API guide at `https://platform.claude.com/docs/en/manage-claude/admin-api.md` describes how to authenticate, and also covers SDK and CLI usage and member, invite and key management.